Before letting his team use a new tool for valuing companies, a head of equity research wants to know what it will do from start to finish. The tool is the DCF Valuation Command in the financial-analysis plugin of Anthropic's anthropics/financial-services repository. Its stated aim is to "Build an institutional-quality DCF model that uses comparable company analysis to inform valuation ranges." A DCF, or discounted cash flow model, values a business from its future cash flows, and comparable company analysis looks at similar public companies.

The workflow has five steps:

1. Gather company information.
2. Run comparable company analysis.
3. Build the DCF model.
4. Cross-check the valuation.
5. Deliver the output.

Peer analysis comes second so that its results can inform the model's assumptions in step three and serve as the yardstick for the checks in step four.